# Decision guide: can my SDK stream from the tool runner, and what do I call?

The Claude SDK tool runner, in beta on every model, automates the tool-use loop. Streaming lets you handle each turn's response as it arrives, with one stream per API call. Work through these questions to find the right entry point.

**Is the project in Rust?** No tool runner exists in that SDK. Write the manual tool-use loop.

**Is it in PHP?** The runner is there, but it cannot currently stream.

**Is it in Python or TypeScript?** Add a request parameter, `stream=True` or `stream: true`, to the call that creates the runner.

**Is it in Go?** Change how the runner is built. Replace `NewToolRunner` with `client.Beta.Messages.NewToolRunnerStreaming`, which takes a `[]anthropic.BetaTool` and `anthropic.BetaToolRunnerParams` wrapping `BetaMessageNewParams`. Then nest two ranges, `for events, err := range runner.AllStreaming(ctx)` and `for event, err := range events`, and test `err` in each.

**Is it in C#, Java or Ruby?** Keep the runner you already have and call its streaming method.

* C#: `runner.Streaming()`.
* Java: `runner.streaming()` on a `BetaToolRunner`. Each turn arrives as a `StreamResponse<BetaRawMessageStreamEvent>` that you must close afterward:

```java
for (StreamResponse<BetaRawMessageStreamEvent> stream : runner.streaming()) {
    try (stream) {
        stream.stream().forEach(event -> IO.println("event: " + event));
    }
}
```

* Ruby: `runner.each_streaming do |stream|` on a runner from `client.beta.messages.tool_runner(...)`, with `stream.each do |event|` inside. Read `event.text` from an `Anthropic::Streaming::TextEvent` and `event.partial_json` from an `Anthropic::Streaming::InputJsonEvent`.